Starting a subagent migration on your own agent repo comes down to one sentence in Claude Code, opened in that repo: `Run the single-agent-loop skill.` The skill has to be in place first, at `<your repo>/.claude/skills/single-agent-loop`. These commands put it there:

```bash
git clone https://github.com/anthropics/single-agent-loop-kit
cp -r single-agent-loop-kit/skill <your repo>/.claude/skills/single-agent-loop
```

The cloned repository is Anthropic's single agent loop kit, and the folder being copied is `skill`.